**`Update or unset the environment variable`**

This form of Claude Code's disabled-organization error means Claude Code found no claude.ai login to fall back to:

```text
Your ANTHROPIC_API_KEY belongs to a disabled organization · Update or unset the environment variable
```

You have two options. Unset the key in your shell and run `/login` in a session, or replace the key with one from an active Console organization. When Claude Code runs in bare mode, replace the key.